# Briefing for Integrators: Ordering, Timestamps and Deprecated Fields in Compliance API Project Data

This briefing covers details that affect code consuming project data from the Claude Compliance API, whose project endpoints sit under `/v1/compliance/apps/projects`.

**List order follows creation time.** `GET /v1/compliance/apps/projects` returns project metadata with filtering capabilities, ordered by `created_at` from earliest to latest.

**The update time has a narrower meaning for some projects.** In a project's details, `updated_at` is the last update timestamp. A project with `is_coordinated` set to true holds remote sessions instead of chats, and for such a project the timestamp moves only when the project's own record changes. A message sent in one of its sessions leaves it unchanged.

**Two identifier fields are deprecated.** In `ProjectRetrieveResponse`, the detailed project object, `organization_id` (a tagged ID) is deprecated, while `organization_uuid` gives the UUID of the organization that the project belongs to. In `ProjectDeleteResponse`, which is returned when a project is deleted, `id` is deprecated in favor of `claude_project_id`, and the two always hold the same value. That response confirms the deletion with the constant `type` value `"claude_project_deleted"`.

**Empty tags prove little.** The `tags` map pairs the text of each tag key with the text of its value. It comes back empty when tags aren't served for the project, so emptiness does not always mean that the project has none.

**Descriptive fields.** The detailed object also supplies `name`, `description`, `attachments_count` and `created_at`. Its `instructions` field holds the project's custom instructions or prompt, and `href` is a URL to view the project in claude.ai, or null.